### Upgraded the Go SDK and my version-selecting field is gone

*Moved past 2.16.0 of the Anthropic Go SDK. `OfBetaManagedAgentsAgents` no longer exists. Was selecting an agent version removed from Claude Managed Agents sessions?*

It wasn't removed; the field lost its trailing "s". On `anthropic.BetaSessionNewParamsAgentUnion`, the variant that picks a specific agent version has two spellings, depending on the release:

- Go SDK 2.16.0 and earlier: `OfBetaManagedAgentsAgents` (plural)
- Later releases: `OfBetaManagedAgentsAgent` (singular)

On your newer release, the field looks like this:

```go
Agent: anthropic.BetaSessionNewParamsAgentUnion{
    OfBetaManagedAgentsAgent: &anthropic.BetaManagedAgentsAgentParams{
        ID: agent.ID,
        // set Version to the agent version you need
    },
},
```

Code that has to compile against 2.16.0 or older keeps the plural name. Sessions that don't need a particular version can skip this variant and pass the ID with `OfString: anthropic.String(agent.ID)`.